An insurance quoting site sends Messages API requests to Claude through Amazon Bedrock, and an older service in the same company uses Amazon Bedrock (bedrock-runtime). Quotes sometimes fail, and the developer cannot tie a failure to the page that triggered it. He is also sketching a future agent and wants the same visibility there.

For the quoting requests, OpenTelemetry tracing is the match. This vendor-neutral standard records each request as a trace, and he can see Claude requests inside his application's own traces, linked to the feature that sent them. It is available for the Messages API on all models on both Amazon Bedrock and Amazon Bedrock (bedrock-runtime).

The agent plan needs a separate check. Managed Agents is not listed as supported for tracing on either Bedrock platform. Claude Platform on AWS does list it.